The session viewer's transcript, in the Claude Console, groups a Claude Managed Agents (beta) conversation by model request. It contains thinking, tool calls together with their inputs and results, and message text as that text streams in. The transcript also serves as an export point: you can filter the events, then copy them or download them as JSON, with no code involved. Access to the viewer is restricted to Developers and Admins.